**Q: New to this. Our app rebuilds the first user message on every request, and we're updating its template. Is that OK for Claude conversations in progress?**

Leave the first message of a running conversation exactly as you last sent it. With preserved thinking on the Claude API, replayed `thinking` blocks go through a prefix check, which confirms that the conversation before each block has not changed. The opening message is part of that history, so use the updated template for new conversations only. The exception is deliberately moving a file out of the opening message or out of `system`. That move invalidates all earlier thinking, so pair it with deleting all earlier `thinking` and `redacted_thinking` blocks, once, between tool rounds, and record that you did it.